**We resell Claude to our own customers and offer them Enterprise Frontier Safeguards. How do we keep track of who has been approved?**

Claude Platform reports each customer's Enterprise Frontier Safeguards (EFS) status in two places. One is a field, `programs.efs`, on the customer's user profile, which holds the status and the features that the approval covers. The other is a webhook event, `user_profile.program_status_updated`, which tells you that a customer's status might have changed.

The two do different jobs. The event is a prompt to look and contains no status, while the field has the answer. When an event arrives, retrieve the profile it names with `GET /v1/user_profiles/{id}` and read `programs.efs`.